**A bare letter from Claude with no prefilled assistant turn**

To get just the option letter from `claude-opus-5-6` through the Messages API, move the explanation into Claude's thinking and keep it out of the reply. A system prompt asks for this, and `messages` holds a lone `user` turn. Leave room for reasoning, since thinking tokens count toward the output limit, `max_tokens`. A value such as `1024` suits this case. The same limit is spelled `MaxTokens` in C# and Go, and `maxTokens` in Java and PHP. A Python version:

```python
question = "What is Latin for ant? (A) Apoidea, (B) Rhopalocera, (C) Formicidae"
message = anthropic.Anthropic().messages.create(
    model="claude-opus-5-6",
    max_tokens=1024,
    system="Work out the answer in your thinking. Reply with only the letter, in plain text.",
    messages=[{"role": "user", "content": question}],
)
```